A long-running agent can lose reliable recall of details that are still sitting in its context window. Fitting under the 1M-token limit of Claude Opus 4.6 or Claude Sonnet 4.6 avoids a rejected request, but facts from early turns get buried deeper as more content accumulates, and they become harder to retrieve accurately. The Claude Cookbook's context engineering notebook calls this degradation context rot.